Lena switched Excel to manual calculation so Claude for M365 could rework formulas in her payroll model. Later she glanced at a sales tracker open in another window on her desktop and noticed its totals were not updating.

The setting reaches further than one file on the desktop. In Excel on the desktop, Calculation Options, Manual on the Formulas tab applies to every open workbook, so her sales tracker was paused too, and its results stay out of date until she presses F9. In Excel on the web, Manual applies only to the current workbook. One more detail affects her timing: in Manual mode, saving can recalculate the workbook. When Claude is done, Lena presses F9, has Claude verify the formulas, and selects Calculation Options, Automatic.